**Ready-made cards in Claude Desktop on 3P**

Quizzes, itineraries, comparisons, and product lists can appear as ready-made cards in Claude's answers in Claude Desktop on third-party (3P), version 20.10192.0 or later, but only after an administrator turns them on. Before doing so, an organization whose own telemetry collector records Claude's responses should note that cards are missing from those records. The cards start out disabled, and enabling them means setting `mcpAppWidgetsEnabled` to `true`.